**`client.userProfiles.actionURLs.create` (Anthropic TypeScript SDK)**

`actionURLs` is a namespace nested under `client.userProfiles` in the Anthropic TypeScript SDK, spelled with `URL` in capitals. Its `create` method takes the ID of a user profile followed by a parameters object, sends POST /v1/user_profiles/{user_profile_id}/action_urls, and returns a `UserProfileActionURL`. The HTTP path writes the same name in lowercase, as `action_urls`.

```ts
client.userProfiles.actionURLs.create(userProfileID, { ...params })
// -> UserProfileActionURL
```